A recycling-guide chatbot gets asked where to drop off old paint, and its answers point to places far from the person asking. For some visitors the site knows a city, and for others only the browser's time zone.

The `user_location` object on Claude's web search tool (Messages API) localizes search results, and partial data is enough. It requires `"type": "approximate"` and at least one of four fields: `city` for the city name, `region` for the region or state, `country` for a two-letter ISO 3166-1 alpha-2 code such as `US`, and `timezone` for an IANA time zone ID.

```json
{
  "type": "web_search_20250305",
  "name": "web_search",
  "user_location": {
    "type": "approximate",
    "timezone": "America/Los_Angeles"
  }
}
```

When more is known, add `"city": "San Francisco"`, `"region": "California"` or `"country": "US"`. The API rejects an unsupported country code with a 400 error.